Before every commit, the developer of a wedding-toast drafting site deletes a pasted Claude API key from `Main.java`, then pastes it back to keep testing. One day the first step will be forgotten.

With the Anthropic Java SDK, the key should not be hardcoded at all. The preferred choice for local development is `fromEnv()`, which resolves credentials from `ANTHROPIC_API_KEY`, `ANTHROPIC_AUTH_TOKEN` or an `ant auth login` profile:

```java
AnthropicClient client = AnthropicOkHttpClient.fromEnv();
```

The developer sets the variable in the shell, or logs in with `ant auth login`, and the Java file holds no secret.

A second form passes a key explicitly. It is reserved for cases where one particular key has to be injected:

```java
AnthropicClient client = AnthropicOkHttpClient.builder()
    .apiKey("your-api-key")
    .build();
```

Testing toasts on a personal machine isn't such a case, so the site uses `fromEnv()`.